The cash-flow-snapshot skill in Anthropic's Small Business plugin accepts a CSV upload, parsed as income/expense tabular data. Four columns are required, with flexible naming: date, amount, type (income or expense) and description. When it is unclear which column is which, the skill directs Claude to display the header row and have the user confirm the mapping.